Keeping a folder-wide PDF job running past one broken file means catching errors per file rather than around the whole loop. The exception goes to `logger.error` along with the filename, `continue` moves on to the next PDF, and files that succeed are reported through `logger.info`. The file list itself comes from matching `*.pdf` in the input directory with `glob`. Anthropic's pdf skill (anthropics/skills, REFERENCE.md) uses this pattern in `batch_process_pdfs(input_dir, operation='merge')`, whose setup looks like this.

```python
import os
import glob
from pypdf import PdfReader, PdfWriter
import logging

logging.basicConfig(level=logging.INFO)
logger = logging.getLogger(__name__)

def batch_process_pdfs(input_dir, operation='merge'):
    pdf_files = glob.glob(os.path.join(input_dir, "*.pdf"))
```